**Q: Could someone paste a curl command for pulling one federation rule from the Claude API? I just want to see it in my terminal.**

This command calls the Get Federation Rule endpoint:

```bash
curl https://api.anthropic.com/v1/organizations/federation_rules/$FEDERATION_RULE_ID \
    -H 'anthropic-version: 2026-10-21' \
    -H "Authorization: Bearer $ANTHROPIC_API_KEY"
```

Set `FEDERATION_RULE_ID` to the ID of the workload identity federation rule, which starts with `fdrl_`.

The variable name `ANTHROPIC_API_KEY` can mislead you here. Its value must be an OAuth access token with the `org:admin` scope, because the endpoint does not accept Admin API keys. That token comes from `ant auth login --scope org:admin` or from a workload identity federation rule. A successful call returns a 200 response with the `FederationRule` object as JSON.